**Q: I'm new to Zoom Marketplace. Where do I click to make my General App send RTMS notifications to my server?**

You add an event subscription in the app's settings. The RTMS webhooks reference in the partner-built Zoom plugin for Claude (GitHub repository anthropics/knowledge-work-plugins) gives these steps for a General App, the app type used for meetings and webinars:

1. Open your app settings.
2. Go to **Features** → **Access**.
3. Turn on **Enable Event Subscription**.
4. Click **Add Event Subscription**.
5. Enter your webhook endpoint URL.
6. Search "rtms" and select the events you need.
7. Click **Done**, then **Save**.

The events are webhook notifications that Zoom sends when an RTMS stream is ready or has ended, such as `meeting.rtms_started` and `meeting.rtms_stopped`.